A university course developer, Mei, is converting lecture slides into text with the Claude API. She wants to know which passage came from which slide, and one long undivided block of prose gives her no way to tell.

The narration prompt in the Claude Cookbook recipe "Working with charts, graphs, and slide decks" fixes the output shape up front. It asks Claude for a single `<narration>` block that contains one `<page_narration>` element per page, numbered with `id=1`, `id=2` and so on through the deck. The recipe sends it to `claude-sonnet-5-5` with the Anthropic Python SDK, as a text block after the PDF. Mei puts this structure into her own prompt:

```
Structure your response like this:
<narration>
<page_narration id=1>
[Your narration for page 1]
</page_narration>
<page_narration id=2>
[Your narration for page 2]
</page_narration>
... and so on for each page
</narration>
```

The outer tags also give her code something to match when it extracts the narration from the response.